A ±30% variance band, paired with the population mean as the point estimate, is the fallback for any customer with fewer than 3 recorded payments. It is not meant for CSV data that has enough history: at 3 or more payments per income source, the band should come from the variance actually observed. Anthropic's Small Business plugin sets both rules in its cash-flow-snapshot skill.